**Can I count how many requests an Inference hooks outage affected, or work out when it ended, using only the Activity Feed?**

The feed won't give you either figure directly. When the circuit breaker trips after sustained failures from your AI security server, your Claude Enterprise organization's Activity Feed gets a single `inference_hooks_circuit_breaker_tripped` activity for that trip, however many requests are affected. Recording it requires the Compliance API to be enabled.

While the breaker stays tripped, per-request Inference hooks activities aren't written, which leaves the trip activity as the feed's only record of that window. If the breaker later resets automatically, that recovery goes unrecorded in every mode.